# How to adopt the SEP-2243 headers without breaking older MCP peers

SEP-2243 (created 2026-02-04, status Final) is the Model Context Protocol (MCP) proposal that mirrors JSON-RPC body fields into HTTP headers on the Streamable HTTP transport. The steps below follow the design as accepted. Later protocol changes are recorded in the current MCP specification, which is authoritative.

## If you maintain a client or SDK

1. When you use the MCP version that introduces the standard headers, send `Mcp-Method`, copied from `method`, on every request and notification you POST.
2. Add `Mcp-Name`, copied from `params.name` or `params.uri`, on `tools/call`, `resources/read` and `prompts/get` requests. The change amounts to one or two more headers per message, next to ones you already send such as `Mcp-Protocol-Version`.
3. Implement `x-mcp-header`, the JSON Schema extension keyword that marks a tool parameter for mirroring into an `Mcp-Param-{Name}` header. A client implementing the MCP version that includes this specification MUST support it.

## If you maintain a server

1. On the new protocol version, you MUST reject any request that lacks a required standard header.
2. Decide whether to serve older clients. A server MAY accept requests without the headers when an older protocol version has been negotiated, but it is not obliged to.
3. Annotate tools with `x-mcp-header` only if you want to. The extension is optional for servers, and tools without it keep working unchanged.
4. Plan for clients that predate `x-mcp-header`. They still function, but they do not deliver the header-based routing benefits that your deployment may depend on.

Support for `x-mcp-header` is therefore asymmetric: using it is a choice for the server, while honoring it is mandatory for clients on that version.